**My skill folder doubles as a plugin. Edits to `SKILL.md` apply instantly in Claude Code, but my change to `agents/` isn't taking. Why the difference?**

Live change detection, the feature that picks up skill edits mid-session, covers `SKILL.md` text. When a skill folder is also a plugin, changes to `.mcp.json`, `agents/`, and `output-styles/` take effect only after you run:

```
/reload-plugins
```

Edits under `hooks/` need that command too, with a single exception: a mod's module file, in the case where it reloads on its own. For your `agents/` change, running `/reload-plugins` is what makes Claude Code apply it.